**Renaming the same session more than once**

If a user retitles a conversation and then changes their mind, the most recent name takes effect. Each change costs little, since it adds an entry to the end of the JSONL transcript and leaves the existing file contents as they are. That append-only, idempotent behavior belongs to `rename_session()`, a session management function in the Python Claude Agent SDK since version 0.1.51.

```python
from claude_agent_sdk import list_sessions, rename_session

project_dir = "/path/to/project"
rename_session(sid, "Haiku", directory=project_dir)
rename_session(sid, "Haiku corner", directory=project_dir)
titles = {s.session_id: s.custom_title for s in list_sessions(directory=project_dir)}
print(titles[sid])  # Haiku corner
```